Two fields between a pair of `---` lines tell Claude that an Agent Skill exists and what it is for. In this example, `name` identifies a PDF Skill and `description` states its function and when it applies:

```yaml
---
name: pdf-processing
description: Extract text and tables from PDF files, fill forms, merge documents. Use when working with PDF files or when the user mentions PDFs, forms, or document extraction.
---
```

This delimited block is the Skill's YAML frontmatter.